**Q: Quick check: the Quartr plugin on the Claude marketplace has four event tools, and one of them is for summaries?**

Correct on both counts. The Quartr plugin's tool list in the Claude marketplace includes four tools with "event" in the name: `list_events`, `get_event`, `list_event_types` and `get_event_summary`. The last of these is the summary tool, and it corresponds to the event summaries that Quartr names among the content it offers from public companies. Keep it distinct from `get_document_summary`, which is a separate entry in the same list and is named for documents rather than events.